**Can we be on Enterprise Frontier Safeguards while letting Anthropic host the storage? We'd rather not run another bucket.**

No. Enterprise Frontier Safeguards (EFS, in beta) requires customer-owned storage, which means your Sealed Safety Data (prompts, responses, and model reasoning encrypted in Anthropic's format) is kept in a bucket in your own cloud account. That bucket is called the Safety data bucket, and EFS needs one.

To choose it, open the workspace's Data retention page in the Claude Console (https://platform.claude.com/data-controls/retention) and select the bucket under **Sealed Safety Data storage**. A workspace on Anthropic-managed storage isn't on EFS, and a workspace that stops using customer-owned storage leaves EFS.